"How Claude marks AI-generated content" is an Anthropic support article that lists the models and platforms covered by Anthropic's text watermark, the mark carried by text from supported Claude models. It is at https://support.claude.com/en/articles/16266773-how-claude-marks-ai-generated-content. A second resource, the Anthropic news post "How Claude's text watermark works," supplies the background and is at https://www.anthropic.com/news/claude-text-watermark.